Keeping sensitive material out of Claude's configuration and off users' laptops is an outcome that Palo Alto Networks claims in its Claude marketplace listing. The stated reason is that sign-in is handled by Idira, which is also where the PAT, OAuth and API key credentials are held. This arrangement is part of the Idira Secure AI Agents plugin, through which Claude reaches MCP servers and databases.